The `daily-production-report` skill, from Anthropic's Claude for Manufacturing plugin, tells Claude to check `safety_flagged` on every record whose `source_system` is `breakdown_diagnosis` before the record goes anywhere. If the value is true, the record leads the report, after the lines from the lockout check and above both downtime rankings (by minutes and by frequency). If it is false, the record joins the downtime log as an ordinary row. If it is absent, the record is blocked. A missing flag is never read as false.